**Is streaming enough to kill the blank screen?**

*I was told that once a Claude API request streams, text appears right away. Ours has thinking enabled, and testers still report an empty pane at first. Did we misconfigure it?*

Probably not. Streaming delivers output as it is produced, but when the model thinks before answering, a streamed response can open with seconds of nothing. What streams during that thinking phase is decided by the `display` field on the thinking configuration. It offers three behaviors: nothing readable, a readable summary of the thinking, or the short progress notes that some models write between tool calls. The accepted values and the defaults depend on the model, so check them for the Claude model you call before changing the field.